**BAA only vs. BAA plus Legacy ZDR: different paths to EFS on AWS?**

Yes. With just a Business Associate Agreement (BAA) with Anthropic, nothing about the BAA itself stops you from using Enterprise Frontier Safeguards (EFS, in beta) on Claude Platform on AWS. When the company has both a BAA and a Legacy Zero Data Retention (ZDR) arrangement, set up EFS in a new organization. In that second case, don't declare your current organization free of protected health information (PHI), whether the Verification Portal prompts you or your account team is the route. Either way, EFS isn't covered under the BAA, so PHI must stay out of workspaces that use it.